Triaging creative requests, giving tailored recommendations on ad designs and streamlining ad creation were tasks that an unnamed leading outdoor advertising company could carry out with AI, according to Anthropic's customer story on Asana. The company was exploring AI as a way to transform its creative request process. The product it used for this was Asana AI, which is powered by Claude.